Bad Zoom credentials can be caught at the moment a backend service asks for its access token. The example code logs the problem and tells the operations team to check the credentials:

```javascript
logger.error('Invalid Zoom credentials');
alertOps('Zoom integration broken - check credentials');
```

Both lines run only when `error.response?.data?.error` equals `'invalid_client'`, the error read as a sign of invalid credentials. This handling comes from "Backend Automation with Server-to-Server OAuth", a guide in the Zoom plugin for Claude.